Lex from SigmaStudioz is the maker of a Claude marketplace plugin that is marked "Anthropic verified" and deals with planning timeboxed engineering spikes. That plugin is called Engineering Spikes. Anyone browsing the plugins on claude.com will find it credited with the words "Made by Lex from SigmaStudioz," while the "Anthropic verified" mark sits next to the description of what the plugin does.